**Decision Guide: Which Check Applies to Which Trial Data**

A protocol drafted with the clinical-trial-protocol skill (from Anthropic's anthropics/life-sciences repository) uses several kinds of data check. The questions below show which one the skill assigns in each case. Throughout, eCRF means electronic case report form.

**How should the study be monitored overall?** The options are on-site monitoring, central monitoring or a combination. Intensity follows the risk level, in line with the FDA guidance "Oversight of Clinical Investigations — A Risk-Based Approach to Monitoring".

**Is the data point a key one?** The primary endpoint, serious adverse events (SAEs), eligibility and informed consent are key, and they receive 100% source data verification (SDV). In SDV, the monitor compares eCRF entries with source documents to verify accuracy, completeness and consistency. Any other data point receives targeted SDV, carried out on a sample of participants.

**Is the concern an outlier, an unusual pattern or potential fraud?** Central monitoring uses statistical methods to detect these. It is a remote, real-time review of eCRF data for quality, consistency and patterns, and it is risk-based in focusing on key data points.

**Is a value out of range or inconsistent?** Quality control covers this through automated range, consistency and logic edit checks in the eCRF. The system generates a query, and the site replies with a correction or an explanation.

**Has a protocol deviation occurred?** All deviations are documented and tracked. When a deviation recurs, corrective and preventive actions (CAPA) are implemented.

**Is the question how quality is changing?** The skill calls for defined metrics, namely query rates, deviation rates, enrollment rates and monitoring findings. These are tracked over time and reviewed at study team meetings.